**Device egress for the Microsoft 365 connectors**

The two Microsoft 365 connectors for Claude Desktop on third-party inference need different outbound network access from user devices. The remote connector, hosted by Anthropic, needs egress to `login.microsoftonline.com` and the connector host. The local connector, built into the app, needs egress to:

- `login.microsoftonline.com`
- `graph.microsoft.com`
- The tenant's SharePoint and OneDrive hosts
- `*.svc.ms`